Editing a cached passage, moving a `cache_control` marker to another block, waiting past the default 5-minute lifetime, or caching too few tokens are all things to rule out when a Claude API application behaves unexpectedly with cached prompts. The token floor has no single value, so confirm it for the model and platform in use. Identical sections, unchanged explicit marker locations, timely calls and a long enough prefix are items on the troubleshooting checklist for prompt caching.